A failed Claude API call gives the caller several things to work with. There is an HTTP status code, a response body with a defined shape, and a request ID. Naming a beta that the organization can't access, for example, produces status `400`, a body whose nested error type is `invalid_request_error`, and a `request_id` field. Applications that call the API through the SDK can handle such errors with the SDK's typed exceptions.